For a prompt that changes an avatar photo without replacing it, six phrasings serve as defaults, each pointing at the photo as `@Image1`: "Same exact image as @Image1, but with...", "Keep @Image1 unchanged. Add...", "Preserve every pixel of @Image1 except for...", "Take @Image1 as-is and only change...", "Modify @Image1 by adding..." and "Edit @Image1 to add...". They are the edit-style triggers in the verb library of the QuickDesign skill, hosted in anthropics/claude-plugins-community.